Half an hour after a construction-estimating firm's owner restricted its Claude Enterprise organization to office networks, an estimator at home is still working with Claude in an Office add-in. The owner wonders whether the save failed.

It may simply not have arrived yet. Changes to the IP allowlist, a beta feature, can take up to 15 minutes to apply, and in a Claude Enterprise organization they can take longer to reach three places: connections that are already open, the Office add-ins, and Remote Tools. Activity there after the 15-minute mark doesn't show that the list is broken.

To verify the list in Claude Enterprise, the owner asks users on each network, such as head office, the branch, and the VPN, to confirm that they can still open Claude. Any network where people are blocked needs its public address added.